S&P Global - Adaptive Retrieval was built by Kensho. The plugin's listing in the Claude marketplace describes Kensho as "S&P Global's AI innovation engine." What Kensho built is a system that accepts natural language queries, routes across S&P Global data sources and assembles cited results, according to that same listing.